Adaeze does IT support for an events company. Its Windows meeting bot signs in to Zoom fine at the office but fails on a laptop at a conference venue. She has already checked the token, the sign-in call's return value and the callback logging.

That leaves the fourth and last troubleshooting step in the Zoom plugin's Windows Meeting SDK authentication guide: test the network. The guide places this test before the call to `SDKAuth`, the function that authenticates with the JWT (JSON Web Token), and suggests trying to access zoom.us or checking the internet connection:

```cpp
// Before SDKAuth
std::cout << "Testing network..." << std::endl;
// Try to access zoom.us or check internet connection
```

The snippet only marks where the check goes, so Adaeze's developer has to supply the check itself.